**Q: Update Federation Rule response, Claude API: what's in `type`?**

The `FederationRule` object returned by `POST /v1/organizations/federation_rules/{federation_rule_id}` has a top-level `type` field, and the example response sets it to `"federation_rule"`. That object describes an authorization rule binding an external OIDC identity to Anthropic.

```json
{
  "type": "federation_rule",
  "target": {
    "type": "service_account"
  }
}
```

The excerpt above shows why the path matters when you parse the body. A second `type` sits inside `target`, and it describes the rule's target, which is currently always a `service_account`. Read the top-level key when you want the type of the rule object itself.